# Briefing: Fields Covered by the `crm-autopilot` Deal Cleanup

**Subject.** The cleanup checklist used by `crm-autopilot`, a skill in Anthropic's small-business plugin, which is published in the anthropics/knowledge-work-plugins GitHub repository.

**Scope.** A cleanup examines seven things on a CRM deal: last activity date, next step, deal stage, close date, amount, associated contacts and notes hygiene. Claude is instructed to cover every item, present the results as a review list, and write nothing beyond what the user approves.

**Field names.** The checklist uses HubSpot's names. Last activity is `notes_last_updated`, the next step is `hs_next_step`, the stage is `dealstage`, the close date is `closedate`, and deal size is `amount`. Contacts are read from deal associations, and notes are the notes on the deal.

**Next step.** The question is whether `hs_next_step` still matches what was agreed in the latest email or meeting. A field reading "send pricing" is flagged once a later email shows that pricing went out. An empty field is flagged when a recent meeting explicitly set a next action. Claude is to propose a replacement value, or a blank if the step is completed, with current and proposed values side by side.

**Amount.** A flag is raised when the latest email or meeting mentions a different deal size. Three kinds of evidence count: explicit revised pricing in a pricing email, scope expanded in a meeting, and reduced scope that the customer accepted. The proposal is displayed as current → proposed.

**Caution for Salesforce users.** On Salesforce the `Amount` field is flag only. A discrepancy is reported, and the field is never written.